**Tokens per case in a Claude eval estimate**

Tokens per case is a measured quantity in the cost estimate for a Claude eval, taken from the result rows of the pilot (the initial trial run). It equals input plus output tokens. If the eval is model-graded, the input and output tokens of the judge, the model that does the grading, are added. It is reported as a spread, `min / median / max` per case, and not just as a mean.